**The pull request label in agent view**

The pull request label is a link Claude Code adds at the right edge of a row in agent view (`claude agents`, research preview) once that background session opens a pull request. It reads `#1234` for a pull request and `!1234` for a GitLab merge request. Sending the session a follow-up doesn't remove it: the label remains while the row returns to live progress. Claude Code emits the link even where it can't detect hyperlink support, for example over SSH or tmux. Setting `FORCE_HYPERLINK=0` renders the label as plain text.